Presien, a physical AI company focused on construction and mining, is offering its OEM partners a way to embed its intelligence directly inside their own platforms through MCP. These OEM partners are the manufacturers of excavators, mining trucks, bulldozers and other heavy machinery. Anthropic's case study says the arrangement gives them a native experience without switching tools.